A board-game café chain wants Claude to look up its game shelves through an in-cluster MCP server. The engineer is defining which workload may authenticate and is unsure what name the workload will carry.

He is installing MCP tunnels on Claude Platform (research preview, access by request) with the Anthropic Helm chart and programmatic access. The chart's setup component runs under its own ServiceAccount, which the Workload Identity Federation rule must name. For release `mcp-tunnel` in namespace `mcp-tunnel`, the rule is:

| Field | Value |
| --- | --- |
| Subject | `system:serviceaccount:mcp-tunnel:mcp-tunnel-setup` |
| Audience | `api.anthropic.com` |
| Scope | `workspace:manage_tunnels` |

The audience shown is the chart's default and has no scheme. The ServiceAccount name follows Helm's `fullname` convention, so with any other release name he confirms it before creating the rule:

```bash
helm template <release> ... | grep -A2 'kind: ServiceAccount'
```